**Finding the Story in a Week of Funding Rounds**

S&P Global's partner-built plugin in the anthropics/financial-services GitHub repository contains a skill called funding-digest, which produces a one-slide PowerPoint summary of recent funding rounds from S&P Global Capital IQ data. Between pulling the rounds and designing the slide, Steps 4 and 5 of the skill direct Claude to add context and work out what matters.

Step 4 covers context. For any company involved in a significant deal, meaning a large round or a notable valuation shift, Claude is told to fetch a brief description that adds background to the narrative:

```
get_company_summary_from_identifiers(identifiers=[notable_companies])
```

Step 5 starts with individual rounds. Six conditions earn the label "Notable": a round of $100M or more; a down round, where the pricing trend is down; a new unicorn, whose post-money valuation crosses $1B; a significant valuation jump, with post-money at least 2x the last known valuation; a repeat raiser, meaning the same company raising again within 6 months; and an unusually large investor syndicate.

Attention then widens to the whole period. The skill lists the trends to identify: total capital deployed compared with what is typical (only if historical data is available), the hottest sub-sectors by number of rounds and by capital, whether early-stage or late-stage rounds dominate, the most active investors, geographic concentration, and whether pre-money valuations are compressing or expanding.

All of this feeds 3–5 key takeaways, which the skill calls the centerpiece of the slide. Each should be one sentence, punchy and data-backed. One of the skill's own examples reads: "Down-round activity ticked up: 2 of 6 late-stage rounds priced below prior valuations."